**What is Email Campaigns - Automations.app, and does installing it hook Claude up to my Poptin account?**

Email Campaigns - Automations.app is a plugin on the Claude marketplace (claude.com/marketplace/plugins) that supplies 14 AI agent skills for setting up and managing email campaigns in Poptin. Installing it does not connect your account. The listing describes the plugin as "Instruction-only", meaning that it provides skill instructions for campaign work and that Poptin has to be connected separately. One of the 14 skills, `connect-poptin-campaigns`, helps with making or troubleshooting that connection. Other skills in the set handle tasks such as drafting campaigns, applying templates, building segments and analyzing performance.